Clay is "a self-learning revenue engine," in the words of Kareem of Clay, quoted in "The Claude Code guide for startups" (August 20, 2026). He explained that the more a customer uses it, the more Clay knows who that customer's best customers are, what to say, and what has and hasn't worked, which changes over time. "I think the moat for any company right now is that it needs to be self-improving," he said. He described the race as being about whoever can get to distribution fastest.